**If a user picks "All Regions", doesn't the dashboard end up looking for rows whose region is literally "all" and find nothing?**

It doesn't, because the build-dashboard skill converts that choice before filtering. The skill is part of the data plugin in Anthropic's anthropics/knowledge-work-plugins repository, and its dropdowns begin with `<option value="all">`. The helper that reads a dropdown returns `null` for that value:

```javascript
function getFilterValue(selectId) {
    const val = document.getElementById(selectId).value;
    return val === 'all' ? null : val;
}
```

The combined filter method `applyFilters()` only tests a field when its filter value is set:

```javascript
if (region && row.region !== region) return false;
```

With `region` equal to `null`, the check is skipped, so an "All" selection applies no region filter and rows from every region remain.